Calls to Claude Opus 5.6 fail with HTTP 403 on Claude Models on Google Cloud (Google managed) when the project has neither data sharing turned on nor approval for zero data retention with that model. Which remedy fits depends on your requirements. Data sharing opens your prompts and the model's responses to Anthropic, so anyone who requires zero data retention should leave it disabled and reach out to the Anthropic or Google Cloud account team. You can recognize this failure by the phrase in its message: `requires data sharing`.